**`drop_block_probe.py --self-test`: command and billing**

This invocation of the Python probe proves that the Claude API's preserved-thinking check is wired for a chosen model:

```text
python3 shared/preserved-thinking-migration/drop_block_probe.py --self-test --model <the target model id> --yes
```

Preserved thinking requires each replayed `thinking` block to match the conversation that produced it, on models such as Claude Haiku 5.5. The command sends three short requests: one mint, which obtains a thinking block, and two replays of it. All three are billed at the target model's normal rates, so the cost should be stated and approved before the run.